A teaching assistant wants the completed app up on her laptop before a session, so she can show attendees what they are working toward. The app is the `solution/` version of Deal Desk, the workshop sample in Anthropic's anthropics/cwc-workshops repository that offers a chat interface over a research team built on the Claude Managed Agents API.

Two commands chained together install the dependencies and start the app:

```bash
bun install && bun dev
# open http://localhost:3000
```

Once `bun dev` is running, she opens http://localhost:3000 in a browser. Setup is covered in the workshop's root README, whose prerequisites include an Anthropic API key with the Managed Agents beta enabled and the `ant` CLI. The provisioning scripts in `bin/` write IDs into a `.env` file that both the starter and solution apps read.